A mobile developer has two worries about her Claude Code sessions: stray `console.log` calls, which she only wants flagged, and `rm -rf` commands, which she wants stopped outright. Rules in the hookify plugin, from Anthropic's anthropics/claude-plugins-official repository, cover both through the `action` field in a rule file's frontmatter. It has two values.

`warn` shows the rule's message but allows the operation, and it is the default. `block` prevents the operation or stops the session. Her logging rule can stay on `warn`, while the deletion rule needs `block` written out:

```markdown
---
name: block-dangerous-rm
enabled: true
event: bash
pattern: rm\s+-rf
action: block
---
```

When `/hookify` builds the rule, the choices "Just warn" and "Block operation" correspond to these two values.